**My script waits for a Claude Managed Agents session to go idle, grabs the outputs, and deletes the session. Sometimes the final file is missing. Why?**

The script is probably reading the session's file list too early. In Claude Managed Agents (beta), an output file written at the end of the last turn can take a few seconds after the session goes `idle` to appear in that list. Files a session produced are permanently deleted with it, so a file you missed is gone after the delete. Add a check to the script: confirm that every file you expect is in the session's file list, and look again shortly if one is absent. Download what you need to keep, and delete the session only after that.